**On-call runbook: should this Linked billing call be retried?**

Use this runbook when an alert fires on either of two back-end calls in Linked billing, part of Claude Platform OAuth (a Beta Service whose endpoints and behavior can change). The status check, `GET /v1/user_profiles/{id}`, tells you whether a customer is linked. The unlink endpoint, `POST /v1/user_profiles/{id}/unlink`, ends every connection of your app on that user profile. Both run as your app's operator service account.

**Fix the request on `400`.** Look at `oauth_app_id`, which must hold your app's client ID, such as `clid_01ABcDeFgHiJkLmNoPqRsTuV`. Both calls reject a value in any other form. The unlink endpoint also rejects a request that has no `oauth_app_id`, and the status check also answers `400` when the beta header is absent.

**Fix the credential on `401` or `403`.** These codes mean the same thing on both calls. With `401`, the credential is absent or invalid, or its federation rule doesn't grant `workspace:developer`. With `403`, the caller isn't the operator service account of the app named in `oauth_app_id`, or its token is limited to one session.

**On `503`, first identify the call.**

- Status check: retry with backoff.
- Unlink endpoint: some connections might have ended while others remain. Take every `connection_id` that was stored before the failed request and send a revocation request to `auth.claude.com` for each, using the app's client authentication. This works at any time, finishes the job, and leaves alone any connection the customer has made since.

Repeating the unlink with backoff works within a day of the first request, but it also ends a newer connection. After a day, a repeat can return `200` with an empty list without revoking what's left, so those connections can keep OAuth tokens or billing access.